**Q: I'm worried about tokens. If I write a big, detailed skill for Claude, the whole thing gets stuffed into context up front, doesn't it?**

No. Claude skills, which are folders built around a `SKILL.md` instruction file, use a design called progressive disclosure, and it splits a skill into three levels. The first is the YAML frontmatter of `SKILL.md`, which is always loaded. The second is the `SKILL.md` body, loaded when Claude thinks the skill is relevant to the task. The third is the linked files in the skill directory, which Claude explores only as needed. Anthropic's "Complete Guide to Building Skills for Claude" says that this design "minimizes token usage while maintaining specialized expertise."